**What a mid-session effort switch costs the cache**

Picture a coding session that spent many turns on planning and now needs only quick edits, so a lower effort level would do. The Claude Messages API allows the switch by two routes, and the prompt cache is what separates them. One route sends the next request with a changed value at the top level, `output_config.effort`, and risks invalidating some or all of the cache. The other route keeps the cache and is called per-message effort. It is limited to the models that support it.